Rejection is what the Messages API does by default when a Claude Fable 5.2 request carries thinking blocks invalidated by a changed history, while the Message Batches API simply removes such blocks. A developer who wants removal on the Messages API as well can opt in through a beta: send the `thinking-binding-controls-2026-08-01` header and set the parameter below. Measure output token use on real workloads first, because it can go up when earlier thinking is discarded.

```text
thinking.block_binding.prefix_mismatch_behavior = "drop_block"
```